Sandboxed sessions in Claude Code 2.1.349 treat shell startup files differently. On macOS and Linux they run those files in an empty folder, so project-only aliases and functions don't load. In Claude Desktop, variables don't load either; set `env` in settings instead. A second change applies if your shell reads a startup file like `.zshenv` for every command: the session asks before a Bash command that sets a variable runs outside the sandbox, and in `claude -p` it refuses the command.